Claude Code installs dependencies in two stages using its generic tools. First it reads the project files to understand the configuration. Then it uses `bash`, its tool for running commands, to run the appropriate installation commands. Claude Code has no specialized "Install Dependencies" tool, and Claude Academy's course on Claude with Google Cloud's Vertex AI uses this case to show how basic tools combine to complete a specific task.